Preparing to leave a newer release of self-hosted Claude Managed Agents? Open the documentation in that release's archive, which has the complete rollback steps, and make one save before you begin. Using a caller with read access to all vaults, for example an `admin`, keep what the API reports for every active credential behind workload authorization grants, the beta feature that gets agents OAuth access tokens for MCP servers. These are the credentials of type `wag`.